A hotel group submits guest reviews to Claude for summarizing just before its nightly Java job exits. The next morning a different process is supposed to pick up the summaries, and it has nothing to ask for, because the first job threw away what the submission returned.

With the Message Batches API in the Java SDK, that return value is the handle on the work. Passing a built `BatchCreateParams` to `client.messages().batches().create(...)` gives back a `com.anthropic.models.messages.batches.MessageBatch`.

```java
// params is a built BatchCreateParams
MessageBatch batch = client.messages().batches().create(params);
System.out.println(batch.id() + " " + batch.processingStatus());
```

Two of its methods matter right away. `batch.processingStatus()` reports where the batch stands. `batch.id()` is the value that `retrieve(...)` and `resultsStreaming(...)` take later, so the nightly job should store it where the morning process can read it.